A lab manager keeps emailing every new rotation student the same reference files and the same paragraph of instructions to paste into Claude. Students end up starting from slightly different versions.

On Team and Enterprise plans, a shared project solves this. Teammates can start their own Claude Science chats from the same files and instructions. The manager puts the materials in a project, opens the project, and selects **Share**.

One step needs care at creation time. If a **Project coordinator** switch appears when the manager creates a project to share, it should be turned off, because Claude Science doesn't work with it in shared projects yet.